**Top priority on the review-reputation quiet-customer list**

The review-reputation skill in Anthropic's Small Business plugin has Claude build a list of customers who have gone quiet, normally ranked by past value. One group overrides that ranking: anyone who left a bad review and then went quiet goes to the top, regardless of value. The skill explains the exception by noting that these customers "said what was wrong and left anyway."